**I opened `skills/triage/references/` in the On-Call Kit and found files like `test-failures.md`. I assume we're supposed to swap those out for our own?**

That's right. In Anthropic's On-Call Kit (anthropics/oncall-kit), the triage skill is a markdown instruction file that routes to one reference file per failure class, meaning a category of incident. The README says those failure classes are yours to replace. Its example is a payments on-call, which would have `card-declines.md` and `webhook-lag.md` instead of the CI files `test-failures.md` and `merge-queue.md`:

```
skills/triage/references/
├── card-declines.md
└── webhook-lag.md
```

The CI files are there because a CI/build-infrastructure on-call is the kit's worked example.